URLs, page content, and prompt content are all absent from the basic logs that Anthropic keeps for the address checks made by its browser extension, Claude in Chrome. What Anthropic does retain there is the account ID and IP address of the user, the request's timestamp, and the OS/Chrome version. These are the Claude in Chrome safety check logs, which come from checking website addresses against Anthropic's site safety list.